# Worked example: moving between terminal, cloud and SSH sessions in Claude Desktop

This example follows a developer, Priya, through three features that Claude Desktop v1.40609.0 (2026-08-27) brought to Code sessions.

In the morning she started a refactor with Claude Code in her laptop's terminal. After lunch she wanted to carry on in the desktop app, so she opened the Code tab and typed:

```text
/resume
```

The command let her search the sessions begun from the terminal on that laptop. She picked the refactor, and it continued in the app on the same transcript. The search covered terminal sessions from this computer.

Later she was working in a cloud session when Claude suggested a side task, a follow-up to the work in progress. One click could start it on her machine, in the cloud, or in the session she was already in. She chose her machine.

Her last job was an SSH session on a build server over a high-latency link, the kind that stopped dropping its own connection as of this release. When she switched networks mid-stream, the app noticed within seconds. The server was unreachable from the new network, and the session displayed the specific connection error with a Try again button. Earlier versions could show a generic message or sit on "Reconnecting…" indefinitely, re-dialing the host every few seconds in the background.